**Q: I'm new to managing Anthropic resources with Terraform. Is there a way to pull a list of my tunnels into a configuration?**

Yes. The Anthropic Terraform provider, installed from the source address `anthropics/anthropic`, includes a data source named `anthropic_beta_tunnels` that lists tunnels. The results come back in `items`, a read-only attribute holding a list of nested objects, one per tunnel. You read from `items`; you don't set it.

```hcl
data "anthropic_beta_tunnels" "example" {}

output "tunnels" {
  value = data.anthropic_beta_tunnels.example.items
}
```

The provider is in public beta. Anthropic describes it as beta pre-release software and warns that continued development may bring breaking changes that require updates to your configuration.